**"Files rewound to state at message ..."**

When the line `Files rewound to state at message <checkpoint-uuid>` appears in your terminal, a file rewind has succeeded: tracked files are back at their state from that checkpoint, the restore point captured earlier from a Claude Agent SDK session. The process ends right after printing it, without sending a prompt. This confirmation comes from the Claude Code CLI when you resume a session with `--rewind-files`:

```bash
CLAUDE_CODE_ENABLE_SDK_FILE_CHECKPOINTING=true claude -p --resume <session-id> --rewind-files <checkpoint-uuid>
```